When the Claude API disables an OpenTelemetry destination, or deliveries to it keep failing, the organization's admins can hear about it in their inbox. The same is true when a person adds a new destination or alters what an existing one sends or where it sends it. A destination here is the OTLP endpoint that a Claude Console organization configures for span export, and these messages are its email notifications.